Starting a Claude Managed Agents session takes an agent ID and an environment ID. When both resources are defined as files and synced with the `ant` CLI's `ant apply` command, their IDs can be looked up by file path. The path must be written the way the plan displays it, for instance `./environments/cloud.yaml` for an environment or `./agents/summarizer.md` for an agent. These paths are the keys of the `resources` object in `claude-lock.json`.

```sh
jq -r '.resources["./environments/cloud.yaml"].id' claude-lock.json
jq -r '.resources["./agents/summarizer.md"].id' claude-lock.json
```